Months after first trying a demo, a teaching assistant sets it up again in the same workspace for a lab session. The setup script halts with a conflict error while creating the place where the agent runs.

In the road trip planner quickstart from anthropics/claude-quickstarts, a 409 on the environment from `./agents/setup.sh` is a name collision. Claude Managed Agents environment names are unique per workspace, and `quickstart-roadtrip-planner-env` already exists there, usually left by an earlier run of the quickstart's old setup. `ant apply`, the command that setup uses to create resources from files, can't adopt that existing environment.

He has two ways out. He can change `name` in `environments/roadtrip-planner.yaml` and re-run setup, or he can archive the old environment in the Console first.

```bash
./agents/setup.sh
```